Exec form runs a Claude Code hook without a shell, which suits Windows devices with Claude Desktop on 3P that lack Git for Windows. Set `command` to an executable's path with no extra quotes, and put the arguments in `args`, or use an empty array if there are none:

```json
"command": "C:\\Program Files\\Guard\\guard.exe",
"args": []
```

A `.cmd`, `.bat`, or Bash script can't run this way. Write the project folder as `${CLAUDE_PROJECT_DIR}`, braces included. A hook that fails or times out lets the tool call go ahead unless it has `"onFailure": "block"`.